**Q: I heard Copy.ai had already shipped an assistant that reads a marketer's notes and offers to write drafts. True?**

In Anthropic's case study, that assistant was a vision for the future, not a released feature. Kyle Coleman, Chief Marketing Officer at Copy.ai, said, "I envision a day where a marketer could make a note in Copy.ai, and then an AI assistant could ask, 'Would you like me to draft content for these topics?'" He expected more efficiencies and creative possibilities for marketers once that level was reached. The case study also said Claude would continue to serve as the foundation of the company's AI capabilities, and that Copy.ai hoped to integrate advanced features into its platform.